**I like putting the general case at the top of an if/else chain for readability. Any harm in that for Claude SDK errors?**

Yes, it breaks the chain. In the Claude TypeScript SDK every exception class extends `Anthropic.APIError`, so a rate limit error or an authentication error is also an instance of that base class. If it is tested first, it takes every API error and the branches beneath it are never reached. Order the `catch (error)` checks from most specific to least specific:

```typescript
if (error instanceof Anthropic.BadRequestError) {
  console.error("Bad request:", error.message);
} else if (error instanceof Anthropic.AuthenticationError) {
  console.error("Invalid API key");
} else if (error instanceof Anthropic.RateLimitError) {
  console.error("Rate limited - retry later");
} else if (error instanceof Anthropic.APIError) {
  console.error(`API error ${error.status}:`, error.message);
}
```

The final branch then handles only what the three specific classes didn't match.